**Letting readers double-check an answer about a document**

A customer who is told that an opened blender can go back within 15 days may want to see the line in the returns policy that says so, and the store may want to confirm the number too. An app built on the Claude API meets this need with citations. When they are enabled, Claude's response carries quotes taken from the document the app supplied, and each quote comes with its position in that document. The customer and the store can then read the original wording and compare it with what Claude said.